# Troubleshooting Claude Tag: Claude quoted a page but can't open its link

**Symptom.** In a Slack channel, Claude Tag (Claude working as `@Claude` in Slack) answers a question with a cited quote from a web page. You ask it to open that link, and it reports that the host can't be reached.

**Why it happens.** Searching and opening are two separate actions. A web search returns content from the matching pages, and Claude reads and cites that content. Opening a URL is a fetch from the sandbox, the isolated environment built for the thread, and the host must be allowed. This holds whether you pasted the link or a search returned it.

**Work out which route failed.** In an Anthropic-hosted environment, Claude can open a page in two ways:

| Route | What governs it |
| :- | :- |
| Built-in fetch tool | The environment's network access setting. Domain entries, blocked domains and connectors have no effect on it. |
| Sandbox command, such as `curl`, sending a request through Agent Proxy | The Agent Proxy rules |

Agent Proxy is the network boundary around the sandbox. It checks a destination against three allow layers: a credential's allowed websites, an allowed domain entry, and the environment's network access setting. When none of them permits the host, the request is blocked and Claude names that host in the thread so an admin can add it.

**Fix.** Give the channel an environment that allows the host. If the request goes through Agent Proxy, an admin can add a domain entry instead. A domain entry won't unblock the fetch tool, since domain entries don't apply to it.